An IT administrator at a logistics company has been asking each department head to guess how much their staff use Claude. The guesses disagree, and she wants a single per-person report that spans the chat app, the coding tool and Cowork.

The List User Activity endpoint of the Claude Enterprise analytics API produces that report. It is open to organizations on a Claude Enterprise plan and needs an API key carrying the `read:analytics` scope. An `anthropic-version` header is accepted but optional.

```
GET /v1/organizations/analytics/users?date=2027-01-15
```

The response holds `data`, an array of `AnalyticsUserActivity` objects. Each object includes `chat_metrics` for claude.ai, `claude_code_metrics` for Claude Code, `cowork_metrics` for Cowork, plus `claude_apps_tagged_request_count`, `connector_file_download_count` and `connector_file_upload_count`. Data typically lags by one day, so she requests yesterday or an earlier date.